To look back at your Claude usage from a browser or from Claude Desktop, start in Settings. The path depends on which layout you have. If you have the older Settings layout, choose Settings > Reflect. Otherwise, choose Settings > Wellbeing, find the Reflect heading, and select "View." Either route leads to the monthly recap. You will see it only with memory on and on a Free, Pro, Max, or Ultra plan, since Team and Enterprise are excluded, and the gradual rollout may not have reached you yet.